An update is what brings an old chat or project file's search index under your organization's key on Claude Enterprise, provided the key has already taken effect. Picture two project files indexed before key setup, one updated afterward and one never touched. The first is now indexed under your key. The second stays under Anthropic's key until someone updates or deletes it, and it isn't locked if you revoke your key. Both outcomes are part of how customer-managed encryption keys (CMEK) handle search.